A data-pipeline agent launches nightly exports and reports back that a job is unfinished. That report fails with a 404, and after a full resend a later report fails the same way. The developer suspects the conversation is too big to store.

On Claude API message threads (beta, header `message-threads-2026-08-12`), a continue request's new messages can themselves cause `thread_not_found`. Examples are the first image in a conversation that had none, a `compaction` block with a summary, and, with async tools, a `tool_result` block with `status: "running"` or a later `tool_result` for such a call.

Put those async results in the replay, which is a new create request with the full conversation, `system` and `tools`. A create request accepts every result that a request without `thread` accepts. Such a block in a later request can return the error again right after a replay, and that doesn't always mean storage failed.